**I'm on the Free plan. Am I right that I can use Claude Slides and Claude Docs, but not Claude Motion?**

Yes, that's right. Claude Design, Claude Slides, and Claude Docs come with every Claude plan, and Free is one of them. The other two tools in Claude Artifacts are in beta and limited to certain plans. Claude Dashboards is in beta on paid plans, so a Free account doesn't include it. Claude Motion is narrower still: its beta covers Team and Enterprise plans. A Pro or Max subscriber would therefore have Design, Slides, Docs, and the Dashboards beta, but not Motion. Anthropic points to its pricing page for details.